**Q: We run Claude Code non-interactively in auto mode. Nobody is there to press Enter, so what happens when the "this session isn't eligible" classifier notice fires?**

The session continues in auto mode. That notice means the server's checks aren't reaching the session and Claude Code is making its own classifier requests to vet actions such as shell commands. At an interactive prompt it pauses for an answer, but when it can't wait for one, as in non-interactive mode, the run carries on.

One condition can change the outcome. On v2.1.337 or later, if the API has stopped accepting Claude Code's own classifier requests, Claude Code can deny the actions that auto mode would check.